**Recovering from `.claude.json.corrupted.<timestamp>` files in Claude Code**

A `.claude.json.corrupted.<timestamp>` file is a saved copy of a Claude Code configuration file that failed to parse, and it is the first place to look when `~/.claude.json` no longer has your configuration. Search `~/.claude/backups/` and your home directory for one that still has it, fix its JSON, and copy it over `~/.claude.json`. If you can't find or fix one, try the same with a `.claude.json.backup.<timestamp>` file. When none has your configuration, rename `~/.claude.json` and add your MCP servers again with `claude mcp add`.